**Q: A customer on Claude Enterprise never sees our connector's sign-up dialog, yet it showed for my Enterprise account on the test page. Why the difference?**

That's expected. Claude shows no **Continue with Claude** dialog box (Signing in with Claude, in beta) to people in a Claude Enterprise organization, but the connector's test page on claude.ai is an exception and can display it for Enterprise accounts too. Other account-related cases also suppress it. Someone who already has the connector and completed sign-in to your product must remove it and add it again to see the box. A person adding the connector for a whole Team organization doesn't see it, although members do when they first connect. It also stays hidden when an admin manages how members sign in to your connector.